**Bucket details for registering a customer's EFS bucket**

The bucket details are the values that a customer supplies so that you can register their bucket for Enterprise Frontier Safeguards (EFS) on Claude Platform. Two are common to both clouds: a new bucket name and the bucket's region. The rest depend on the provider. For Amazon S3, the customer sends their AWS account ID. For Google Cloud Storage, the customer sends two values, the Google Cloud project number and the project ID.